Last month, QA engineer Rosalind switched off a helper plugin she thought she never used, and she hasn't updated another helper in a long time. Now two of her Claude Code testing plugins report problems, even though everything they need is on her machine.

Both are dependency errors, where a dependency is a plugin that another plugin declares it needs. The two messages mean different things:

| Message | Meaning | Fix |
| :- | :- | :- |
| `Dependency "<dep>" is disabled` | The dependency is installed but turned off. | Enable the dependency, or uninstall the plugin that needs it. |
| `Requires "<dep>" <range>, installed <version>` | The installed version is outside the plugin's declared range. | Update the dependency to a version in the range, or uninstall the plugin. |

Rosalind wants to keep both testing plugins. She turns the first helper back on and updates the second to a version inside the range that the message prints.